# How to collect audit events from the local Microsoft 365 connector

Claude Desktop on 3P logs every approved tool call to its local Microsoft 365 connector, the built-in server that reaches Microsoft Graph from the user's device. Each call becomes a `builtin_m365_call` event, sent to your organization's OTLP telemetry collector. These steps get the events flowing.

1. **Raise the log level.** Set `otlpDesktopLogLevel` to `info` or `debug`. Left at its default, `error`, it doesn't deliver this event.
2. **Find the service.** The records arrive under the `service.name` value `claude-desktop`.
3. **Filter on the body.** In the collector, keep the log records whose body is `builtin_m365_call`. Every record identifies the user.
4. **Read the tool name.** The `m365_tool` attribute holds it, for example `outlook_email_search`. The event omits the tool's arguments and the text of its result, and no value of `otlpContentCapture` adds them.
5. **Read the outcome.** The `status` attribute is `ok`, `error`, or `cancelled`. Two further values mean that no tool ran: `user_disconnected` says the user isn't signed in to the connector, and `respawn_failed` says the app couldn't start or reach the connector.
6. **Look elsewhere for refusals.** When a user declines a call, no `builtin_m365_call` record is written. The refusal shows up in the session's telemetry as a `tool_decision` event whose `decision` is `reject`, so a report that covers declined calls has to collect that event as well.